**`cannot be handed to a teammate intact` (Claude Code deny rules)**

This error means Claude Code did not start a split-pane teammate in an agent team. Claude Code passes the deny rules from the lead's command line to a split-pane teammate on the teammate's own command line, and it stops if the teammate would read one of those rules differently. The message names the rule:

```text
The deny rule "<rule>" cannot be handed to a teammate intact, so the teammate was not started. Remove that rule or move it to permissions.deny in settings, then try again.
```